Tired of saving whole prompts to disk just to spot what changed between turns, the maker of a gardening-catalog chatbot wants the API to do the comparing. A natural follow-up question is whether Anthropic would then hold copies of those prompts.

It would not. For cache diagnostics, used by sending `diagnostics` on `/v1/messages`, Anthropic does not store the raw text of your prompts or Claude's outputs. What is retained, briefly, is a fingerprint of cryptographic hashes and token-count estimates, so that the next request can be compared against it. The feature is eligible for zero data retention (ZDR) on a qualified basis, with restrictions applying to Covered Models. It is not HIPAA eligible. The response names the category that diverged, such as `system_changed`, so the developer still inspects the app's own code to find the exact edit.